Under the `auto` tool permission policy in a Claude Managed Agents multiagent session (beta), the server can allow or deny a tool call itself, and it recognizes a narrow set of inputs as the client's intent. A multiagent session has a primary thread for the coordinator agent and separate threads for subagents. Intent comes only from what the client sends on that primary thread, in two forms: the text of `user.message` events and the description carried by a `user.define_outcome` event.